**What does `app.registerTool is not a function` mean?**

*I copied a sample into my MCP App's view script so that Claude could add items to my list, and I get this error right away. Did I misspell something?*

The name is right, but your SDK is too old. This error means that the installed `@modelcontextprotocol/ext-apps` package, the MCP Apps SDK, is older than 1.7.0. `app.registerTool`, which registers an app tool that Claude can call in the view, requires version 1.7.0 or later.

You can fix it either way. Upgrade the package to 1.7.0 or later, or skip `app.registerTool` and set the `onlisttools` and `oncalltool` handlers, where you describe each tool's input with your own JSON Schema.